# Troubleshooting: a Claude Code skill loads, but its hooks never fire

**Symptom.** A skill declares hooks in its YAML frontmatter. You or Claude invoked the skill, yet the hooks did nothing.

**First step.** Type `/hooks` in that same session. In a terminal session this opens a read-only browser of configured hooks. Selecting an entry reveals the full text of what it runs and where it's defined, for example a settings file path or a plugin name.

If the skill's hooks are listed, treat it as an ordinary hook that isn't firing. If none of them appear, the skill may be under a plugin-only lock or past a hook limit, and in either case it runs without any of its frontmatter hooks. When neither explanation fits, check whether the frontmatter failed to parse.

**Ruling the plugin-only lock in or out.** An organization's administrator can set `strictPluginOnlyCustomization`, a managed setting that locks hooks to plugins and managed settings. Three kinds of skill keep their frontmatter hooks under it: plugin skills, bundled skills, and skills in the managed settings directory. Hooks in your own settings files stop running too.

Type `/status` and read the `Setting sources` line. When `Enterprise managed settings` appears there, ask your administrator whether `strictPluginOnlyCustomization` locks hooks.

**Fix for the lock.**

1. Move the skill into a plugin, since plugin skills retain their frontmatter hooks.
2. List that plugin in a marketplace.
3. Install the plugin from the marketplace.

Claude Code may refuse the marketplace with `is blocked by enterprise policy`. Ask your administrator to allow that marketplace.